FDA-Clinical-Protocol-Template.md is an asset of the clinical-trial-protocol skill in Anthropic's anthropics/healthcare GitHub repository. Its section 8.3.3, "Classification of an Adverse Event", deals with how adverse events (AEs) will be classified. The heading carries the instruction "No text is to be entered in this section; rather it should be included under the relevant subheadings below." Protocol writers therefore place the content under subheadings such as 8.3.3.1 Severity of Event and 8.3.3.2 Relationship to Study Intervention.